# Decision Guide: Which Inputs to Give Claude Code Action

Claude Code Action (repository anthropics/claude-code-action) runs Claude Code on GitHub pull requests and issues, and it decides how to run from its workflow context. The questions below map a goal to inputs. They draw on the project's documentation of experimental features, which are regarded as unstable, may change or be removed at any time, and are not supported for production use.

**Should the action carry out a fixed instruction?** Provide `prompt`. Whenever that input is present, the action runs in agent mode (Automation Mode), its mode for automation.

**Should it respond to people instead?** Omit `prompt`. When there is no `prompt` and @claude is mentioned, the action runs in tag mode (Interactive Mode), its mode for interaction. The smallest such step has only the API key under `with:`:

```yaml
- uses: anthropics/claude-code-action@v1
  with:
    anthropic_api_key: ${{ secrets.ANTHROPIC_API_KEY }}
```

**What happens with no `prompt` and no mention?** Under the documented mode logic, no action is taken when neither is present.

**Does a specialized use case need finer control?** Add `claude_args`, the input documented under Advanced Mode Control for fine-tuning behavior. The documented example places it beside `prompt: "Review this PR"` and gives it two lines:

```yaml
    prompt: "Review this PR"
    claude_args: |
      --max-turns 20
      --system-prompt "You are a code review specialist"
```

That example step also uses `anthropics/claude-code-action@v1` and passes `anthropic_api_key: ${{ secrets.ANTHROPIC_API_KEY }}`.